`not_confirmed_approved` is the mark that the supplier-quote-request skill in Claude for Manufacturing puts on a bid claiming to come from a supplier who is not on the candidate list. Claude does not discard such a bid. It is ingested into a supplier bid record during step 11, given the `not_confirmed_approved` mark, and flagged.